Copies of a Workspace's transcripts, along with its cases (Anthropic's safety findings about those transcripts), have a destination that Terraform can report. The reported setting may run ahead of actual behavior, because a recent change might not be in effect yet. In the Anthropic Terraform provider's `anthropic_beta_workspaces` data source, the nested attributes `external`, `internal` and `none` carry this information, grouped under `items.inference_data_privacy.transcripts_storage`.